A git read that fails on a split index, or that refuses to search submodules, is expected behavior from Claude Code 2.1.353 when the read happens without workspace trust. Running `git update-index --no-split-index` undoes the split index. Anthropic marked this change as breaking, and the component it affects is the self-hosted runner.